Refreshing OAuth tokens for an agent's MCP tools is work that Anthropic takes on in the Claude Managed Agents beta. When those tools need authentication, the developer stores the credentials in a vault and references that vault in the request that creates the session. The reference is passed through `vault_ids`, which appears as `vaultIds` in Java, `vaultIDs` in PHP, `VaultIds` in C# and `VaultIDs` in Go.